**Rejected for a home-made password**

An IT administrator at a school district scripts a subscription so that an agent hears about helpdesk emails. He first leaves the signing key out, expecting the server to issue one, then tries `mypassword123` and gets an `InvalidParams` error.

Both attempts break rules of the MCP Events extension (SEP-3415, created 2026-10-05, status Final). In `events/subscribe`, the webhook field `delivery.secret` is REQUIRED. The client supplies this HMAC signing secret, and the server never generates one. The value MUST be a Standard Webhooks symmetric secret: the literal prefix `whsec_` followed by the base64 encoding of 24 to 64 random bytes. Servers MUST reject any other value with `InvalidParams`.

His fix is to generate between 24 and 64 random bytes, base64-encode them, add the prefix and send the result:

```json
"secret": "whsec_<base64-of-24-to-64-random-bytes>"
```